Imagine three Docker Compose hosts serving one MCP tunnel on Claude Platform (research preview), installed without programmatic access. You rotate the token, update two hosts, and the third reboots. That host cannot reconnect, because the old token stopped being valid at once; a cloudflared crash has the same effect. Set the new `TUNNEL_TOKEN` on every host promptly and run `docker compose up -d cloudflared` on each. This window opens when you click **Rotate token** on the tunnel detail page in the Claude Console.